Two siblings build an aquarium-maintenance app together. One keeps shared logic in a Swift package and edits the manifest by hand, while the other works in Xcode's menus. Both want Claude reachable from Apple's Foundation Models framework, and neither is sure what to install.

The dependency is Claude for Foundation Models, a beta Swift package that requires Xcode 27 (beta) and an OS 27 beta. The sibling who edits the manifest adds this to `Package.swift`:

```swift
dependencies: [
  .package(url: "https://github.com/anthropics/ClaudeForFoundationModels.git", from: "0.1.0")
]
```

The other chooses **File** > **Add Package Dependencies…** in Xcode and enters the repository URL. Either route adds the package. Afterward, `ClaudeForFoundationModels` still has to be added to the dependencies of the target that uses it.